A Compliance Access Key can carry scopes that make it highly sensitive. With `read:compliance_user_data`, it reads every chat, file, project and session transcript in each organization it covers, including material the primary owner has never seen. With `delete:compliance_user_data`, it can erase chats, files, projects and code artifacts permanently. Handle any Compliance Access Key the way you would handle production database credentials: put it in a secrets manager, and never place it in source control or SIEM forwarder configuration. Console Admin API keys, the other key type for the Compliance API, get identical treatment.